# Audit checklist: what an omitted Agent SDK sandbox field means

Every field of `SandboxSettings`, the type of the `sandbox` option of `query()` in the TypeScript Agent SDK, is optional. An audit therefore has to consider the fields that are missing from the code as well as those that are written.

- [ ] **Is `enabled: true` present?** A `sandbox` object full of network rules doesn't sandbox commands without it, because the default is `false`.

- [ ] **May the model ask to leave the sandbox?** When `allowUnsandboxedCommands` is omitted it is `true`. The model can set `dangerouslyDisableSandbox` in tool input, and the permissions system then handles the request. Review the permission setup, or write `false`.

- [ ] **Which SDK version is installed?** `autoAllowBashIfSandboxed` auto-approves Bash commands under an enabled sandbox. Its `false` default holds on Agent SDK v0.3.324 or later, so state the value if an older release may be in use.

- [ ] **Has anyone set `enableWeakerNestedSandbox`?** It enables a weaker nested sandbox for compatibility and is `false` when left out. A `true` should come with a stated compatibility reason.

- [ ] **Whose domain allow entries count?** `allowManagedDomainsOnly` is `false` by default and is a managed-settings-only field, which the SDK accepts through the `managedSettings` option. When it is set there, allow entries from user, project and local settings are ignored. The `allowedDomains` entries and `WebFetch(domain:...)` allow rules from managed settings are the only ones honored.

A baseline that spells out the first four answers:

```typescript
sandbox: {
  enabled: true,
  allowUnsandboxedCommands: false,
  autoAllowBashIfSandboxed: false,
  enableWeakerNestedSandbox: false
}
```